# Questions and answers: starting a Go MCP server and testing it in Claude for Desktop

**How do I create a server object with the Model Context Protocol (MCP) Go SDK?**
Call `mcp.NewServer` from `github.com/modelcontextprotocol/go-sdk/mcp`. Its first argument, an `mcp.Implementation`, sets the server's name and version, and the weather server passes `nil` as the second.

```go
server := mcp.NewServer(&mcp.Implementation{Name: "weather", Version: "1.0.0"}, nil)
```

**What makes it start serving?**
After the tools are registered, call `server.Run` with a context and a transport. For stdio, the transport is `&mcp.StdioTransport{}`:

```go
if err := server.Run(context.Background(), &mcp.StdioTransport{}); err != nil {
	log.Fatal(err)
}
```

**Does stdio change how I log?**
Yes. A stdio server must never use `fmt.Println()` or `fmt.Printf()`, because writing to stdout corrupts the JSON-RPC messages and breaks the server. Use `log.Println()`, which defaults to stderr, or `fmt.Fprintln(os.Stderr, ...)`.

**How does Claude for Desktop learn about the server?**
Claude for Desktop is an MCP host, the application that a server connects to. You list your servers under the `mcpServers` key in its configuration file, `claude_desktop_config.json`.

**Why is there no MCP interface in the app?**
Until at least one server is properly configured, Claude for Desktop doesn't display its MCP UI elements.

**Which version of the app should I test with?**
Use the latest one. Install it from https://claude.ai/download, or update the copy you already have.

**What is left after saving the config file?**
Restart Claude for Desktop.